When the help a user wants depends on a fact or preference they saved earlier, Claude can search for that item in the user's portable memory. The user can also simply ask what that memory contains, and Claude displays it. The memory in question is the user's Configure profile, and both abilities come from the Configure Memory plugin in the Claude marketplace on claude.com.